Claude Whiteboards, the shared board where a team brainstorms with Claude, was described by Anthropic at general availability as rolling out to six plans: Free, Pro, Max, Ultra, Team, and Enterprise. The Free plan comes with a limit on sharing. Boards on that plan can't be shared by link, and they can't be shared by invite.